**`Settings file is empty, and another program may still be writing it: <path>`**

Claude Code shows `Settings file is empty, and another program may still be writing it: <path>` in VS Code, where `<path>` stands for the location of the settings file. Try again in a minute. If the message repeats, put this content in the file:

```json
{}
```